A step that stays locked during HIPAA setup in the Claude Console is waiting for the previous document to be downloaded. There are two documents, the Business Associate Agreement (BAA) and the HIPAA Implementation Guide, and an authorized legal representative accepts the agreement after both. The exact BAA version downloaded is the one that binds the enablement, which an administrator can't disable afterward. Allow up to an hour after acceptance for the controls to apply. This sequence is how an eligible Claude API organization executes Anthropic's standard BAA.